**Q: What do I actually return from the permission callback in the Claude Agent SDK?**

You return either an allow result or a deny result. The callback is the function you pass in query options as `canUseTool` (TypeScript) or `can_use_tool` (Python), and it fires when Claude wants a tool that nothing earlier in the permission flow has approved.

| Response | Python | TypeScript |
| - | - | - |
| Allow | `PermissionResultAllow(updated_input=...)` | `{ behavior: "allow", updatedInput }` |
| Deny | `PermissionResultDeny(message=...)` | `{ behavior: "deny", message }` |

Python uses two result classes, which you can import from `claude_agent_sdk.types`. TypeScript uses a plain object whose `behavior` field is `"allow"` or `"deny"`. The allow shape carries the tool input, and the deny shape carries a message that Claude sees.